"Approve again" has a specific meaning in Claude Platform Linked billing, the beta feature where customers pay for a product's Claude usage through their own Claude organization. It means sending the customer through the same approval as when they first linked, using their existing user profile, without unlinking them beforehand. A customer who approved only the deprecated `org:billing_attribution` scope must do this, with the scopes `billing:attribution offline_access`, to get tokens of their own.